Instructors often begin grading with no clear rubric, according to Yoonseok Yang. One answer is to run through every submission first, group the submissions by the mistakes they share, and show the instructor representative samples that carry preliminary AI grades. By adjusting the rubric and giving feedback on them, the instructor effectively teaches the AI to grade as they would. This is the calibration process of the AI grader from Pensive, the company Yang co-founded, which builds on Claude.